**Self-test: models, prices and token rates for legal summaries on the Claude API**

Cover the answers and try each question first.

**1. A litigation team has no cost constraint yet. Which model does it try first?**
Claude Opus 5.6, because legal summaries have to be accurate. A smaller model, for example Claude Haiku 5.5, becomes worth trying when the length or the quantity of the documents makes cost a concern.

**2. A prompt to Claude Haiku 5.5 measures exactly 100,000 tokens. Which rates apply?**
The lower ones: $0.10 USD per million input tokens and $0.50 USD per million output tokens. The long-prompt prices of $0.50 USD input and $2.50 USD output per million tokens start only when a prompt goes over 100,000 tokens.

**3. How do you learn which side of that line a contract falls on?**
Run token counting on it with the `claude-haiku-5-5` model.

**4. Where does the rate of about 1 token per 2.8 characters come from?**
Anthropic ran its example summarization prompt on one sample sublease agreement. The request consumed about 105,000 input tokens on Claude Opus 5.5 and about the same on Claude Haiku 5.5, which works out to that rate. It is a measurement from one request on those two models.

**5. What does Claude Opus 5.6 charge, and may you reuse an Opus 5.5 estimate?**
It charges what Claude Opus 5.5 charges, which is $4.00 USD per million input tokens and $20.00 USD per million output tokens. Treat the Opus 5.5 estimate as guidance only, since equal prices do not guarantee equal token counts.